**Is the Chrome extension looser about approvals than Claude's desktop browser? Also, my app says "Manually approve", and a colleague's says "Manual".**

Claude in Chrome and the built-in browser in the Claude desktop app run identical safety layers:

* **Manual:** Claude asks before it first acts on a site, unless you've already allowed that site.
* **Auto:** automated safety checks run ahead of most actions.
* **Blocked sites:** some high-risk sites are blocked.

The label difference comes from a legacy layout. If your message box shows **Chat** and **Cowork**, Manual appears as **Manually approve** and Auto appears as **Automatically approve**. Your "Manually approve" and your colleague's "Manual" are the same mode.